Few customers of a custom furniture shop ask outright where their order is. They write things like "It's been a month and the dining room is still empty." The shop's router, built on `claude-haiku-5-5` with the Claude API, sometimes files these as general feedback.

Customers often express needs indirectly, and Claude might misclassify such implicit requests. A typical case is "I've been waiting for my package for over two weeks now," which might be an indirect request for order status.

The fix is to put some real customer examples of this kind in the prompt, each with its underlying intent:

```text
Ticket: It's been a month and the dining room is still empty.
Intent: Order Status
```

For particularly nuanced intents, also state what sets each one apart, so that Claude can apply the same distinction to other tickets.